**Tool use: schemas in, call instructions out**

Tool use with Claude brings external tools and functions directly into the model's responses on the Claude API. The developer describes each tool with a JSON schema. From those schemas the model determines when a tool applies and how to use it. Where a call is appropriate, its output can be an instruction to call the tool, including parameters, in place of plain text. The Anthropic Java SDK supports this feature.